Translating video-game dialogue is the job of one studio's Claude API tool, and its developer wants a better score on a fixed eval. Her plan is to fix the worst transcripts each round and quote the overall pass rate.

The `/claude-api hillclimb` workflow guards against the flaw in that plan. Its analyzer, the step that reads transcripts and proposes changes, will by design fix the particular cases it sees. The reported score therefore has to come from cases it never read.

The prompt set is split using the lightest structure that gives a trustworthy held-out number. The default is train/test, drawn at random and stratified by `tags[0]`: the analyzer reads train, and test is scored every round but never opened. A small set or a cross-case metric isn't split, and its scores are labelled directional. Around 150 or more cases, a third validation slice is optional.